**Q: A colleague gave me a plugin name but not which catalog it's from. Can Claude Code find it from the name alone?**

It can, provided the plugin is in one of your marketplaces, meaning the plugin catalogs added to your Claude Code. In a session, run `/plugin install <name>`, for example:

```
/plugin install code-review
```

Claude Code looks the name up in your marketplaces. When one of them has the plugin, its details open in the `/plugin` panel. When none does, you see `Plugin "<name>" not found in any marketplace`. You can add another marketplace in a session with `/plugin marketplace add <owner>/<repo>`.